`admin` is the role that a person needs in order to switch on risk detection from the console of a self-hosted Claude Managed Agents server. Risk detection reviews selected agents and reports risks in their sessions. The role is not the only condition, because the server must also run a release that includes the feature. If yours doesn't, upgrade the server to a release that does. The server's inference credential must also be able to call Claude Haiku 5.5 (`claude-haiku-5-5`).